**Q: My agent saves notes with the memory tool, and I'm about to turn on clearing of old tool results. Won't that wipe the memory calls too? I'd hate for it to forget what it just wrote.**

That risk is real, and the Claude API has a setting for it. Add `"exclude_tools": ["memory"]` to the tool-result clearing edit, `clear_tool_uses_20250919`, in the `"edits"` array of `context_management`. The exclusion keeps the agent's memory reads and writes from being cleared. Without it, the agent could lose track of what it just saved. In Python:

```python
{
    "type": "clear_tool_uses_20250919",
    "trigger": {"type": "input_tokens", "value": 200_000},
    "keep": {"type": "tool_uses", "value": 6},
    "exclude_tools": ["memory"],
}
```

The memory tool docs recommend this explicitly when layering the two. The trigger and `keep` values are demo settings from a Claude Cookbook run (March 20, 2026) that used the betas `context-management-2025-06-27` and `compact-2026-01-12`.